Until a buyer has picked a bid, four words are off limits for describing it: "awarded", "selected", "chosen" and "placed". An award notice may not be drafted at that stage either. Asking to pursue a supplier does not change this, since it only sets the next step; a selection goes on record when the buyer states that they are going with a bid and their name is attached. These instructions to Claude appear in the supplier-quote-request skill of the Claude for Manufacturing plugin, under the principle that a recommendation is not a decision.